**Q: How do I tell text, JSON and citation deltas apart in the Claude Messages API, and which field holds the payload?**

Check the `type` field of the content block delta, then read the field that goes with it. A `TextDelta` has type `"text_delta"` and carries a `text` string. An `InputJSONDelta` has type `"input_json_delta"` and carries a `partial_json` string. A `CitationsDelta` has type `"citations_delta"` and carries a `citation` field. A text delta looks like this:

```json
{"type": "text_delta", "text": "Hello"}
```

Note that `partial_json` is typed as a string, not as an object. All three types are members of the `RawContentBlockDelta` union, which also includes `ThinkingDelta` and `SignatureDelta`.